**Scopes for a Claude Tag Terraform key**

*Question: Key has `read:claude_tag`. Enough for `terraform apply`?*

Not for applying changes. To manage Claude Tag (Claude's settings in Slack) with Anthropic's Terraform provider, the key needs `read:claude_tag`, and it also needs `write:claude_tag` to apply changes.

Two other details are worth checking. The key must be an Enterprise Admin API key, and the provider reads it from the `ANTHROPIC_API_KEY` environment variable, so set that variable wherever Terraform runs. You also have to meet the Claude Tag API prerequisites, because the `anthropic_beta_claude_tag_*` resources call that API. It's a beta, and only Claude Enterprise organizations have access.